**How `<old_policy>` and `<new_policy>` tags remove ambiguity**

The XML tags `<old_policy>` and `<new_policy>` are angle-bracket labels that tell Claude which of two returns policies is the new one. Consider an online shop's app on Claude Platform that asks for a help center summary of the new policy and pastes both versions one after the other. Without labels, Claude can't tell which is which and might summarize both to be safe, leaving customers with two different return deadlines. With each version wrapped in its tag, Claude can summarize the right one.